Writing test cases for a railway operator's station-support bot, a QA engineer asks how many outcomes to cover when the bot checks whether Claude has a record for a station's Slack channel.

There are three. The bot calls List Slack Channels in the Claude Tag API (beta, Claude Enterprise organizations only) with both `slack_workspace_id` and `slack_channel_id`. List Slack Workspaces with `slack_workspace_id` gives the same set of results.

* **One item:** The channel or workspace is set up, so Claude Tag holds a settings record for it.
* **An empty list:** It isn't set up under those IDs.
* **`404`:** The workspace doesn't belong to the organization, or it is an Enterprise Grid workspace that isn't set up.

The empty list deserves an extra test. A network-wide alerts channel shared with a whole Enterprise Grid might be stored under the Grid's ID, so an empty result under one workspace's ID doesn't prove that no record exists.